Claude Startups, under the expansion that Anthropic announced on October 6, 2026, lets members get the Claude Team plan free for a year. Two limits apply. The free year covers up to five Premium seats, and it is for companies new to Team. A member company that is not new to the Team plan falls outside this particular benefit.